`billing_policy` is a request parameter that the Anthropic TypeScript SDK began supporting, in beta, with version 1.10.0 on 2026-11-17. The same release added several error codes: `contract_spend_limit_reached` on messages, `user_profile_billing_not_authorized`, and a group of error codes for linked billing refusals.